# Reading the status code on a CMEK error

With customer-managed encryption keys (CMEK), Anthropic calls a key that lives in your own key management service. When that call goes wrong after setup, requests to Claude return one of three named errors, and the status code tells you whether to change a setting or send the request again.

| Error | Status | What happened | First move |
| --- | --- | --- | --- |
| `cmek_key_disabled` | 400 | The key management service refused Anthropic's call | See whether the key is disabled |
| `cmek_key_network_blocked` | 400 | Network access controls stopped the call | Allow Anthropic's published IP addresses |
| `cmek_key_unreachable` | 503 | Anthropic couldn't reach the key | Retry |

The two 400 errors point at configuration on your side. `cmek_key_disabled` arrives with the text "Customer-managed encryption key is disabled or revoked. Re-enable the key to restore access." If the key turns out to be enabled, check next whether Anthropic's access to it was removed. Two limits apply when access returns after the fix.

For `cmek_key_network_blocked`, the key may be healthy. The obstacle is something like a KMS firewall or an IP allowlist, and Anthropic support is the contact when those rules already look correct.

The 503 calls for a retry. Should `cmek_key_unreachable` persist, confirm in the key management service that the key is available, or contact Anthropic support.

A feature can also stop working because CMEK turns it off. Claude Platform and Claude Enterprise each have their own list of affected features, so consult the one for your product. A problem that matches no documented cause goes to your Anthropic account team.